**Any healthcare companies using Claude Tag? Names?**

Insight Health, Tennr, and Medallion are three of them. All three are healthcare organizations that are building human-agent teams with Claude Tag, meaning teams in which people and AI agents work together. Anthropic covers the three companies in a piece titled "How healthcare organizations use Claude Tag," which appears in the Healthcare & life sciences category of the Claude Resources page. The account is written in the present tense: Insight Health, Tennr, and Medallion are described as in the process of building these human-agent teams with Claude Tag.